Giving a Claude Managed Agents session a file to work on takes two steps in C#. First upload the file with the Files API and keep the returned object, called `meta` here, for its `ID`. Then mount the file by adding one line to the argument of the beta method `client.Beta.Sessions.Create`:

```csharp
Resources = [new BetaManagedAgentsFileResourceParams { FileID = meta.ID }],
```

The list is the session's `Resources`, and the entry type for an uploaded file is `BetaManagedAgentsFileResourceParams`.